**Q: What are the rules for tables and charts in clinical-trial-forecast reports?**

The report style guide of Anthropic's clinical-trial-forecast skill (anthropics/life-sciences repository) calls for a table when there are 3 or more comparable numbers, leaving prose for the argument. Every table is followed by a short paragraph saying what each row contributes and why it carries the weight it does. Tables have visible gridlines, and one wider than about 7 columns is split into two stacked tables so that it fits a page.

Each figure caption states in one sentence what to take from the figure, and a figure without a takeaway is dropped. The guide's examples of helpful figures include placebo response across trials, attrition, powering sensitivity and a timeline.